When users of the Claude for Office add-in may not attach files that carry a certain Microsoft Purview sensitivity label, the rule looks at the label on the attached file itself, which can be an Office file or a PDF. The admin writes an `access_policies` statement with `"effect": "deny"` and a resource of type `uploaded_file`, and identifies the label this way:

```json
{ "type": "mip_label_guid", "equals": "<guid>" }
```

The action that this statement denies, and that governs whether a file may be attached, is `file.upload`.